**Claude Agent SDK: resume wants an ID. Where do I get it?**

Take it from the result message, which is `ResultMessage` in the Python SDK and `SDKResultMessage` in the TypeScript SDK. Both carry a `session_id` field, and you read it as `message.session_id` in either language. A session is the stored conversation history of an agent run, and its ID looks like `5b3f2c1a-8d4e-4f6b-9a7c-2e1d0f9b8a6c`.

Two operations require that ID: resuming, which returns to a specific session and adds to it, and forking, which starts a new session from a copy of its history. Every result message includes `session_id`, whether the run succeeded or ended in an error, so a run that yielded an error result still gives you an ID to work with.